**API tracing is on for our Claude Managed Agents sessions, and I believed that covered all tool runs. Is that still true when we host the sandbox ourselves?**

No. In a Managed Agents self-hosted sandbox, your infrastructure executes the tools, so the Anthropic SDK produces the tool spans instead of the API. They come from the environment worker in the Python, TypeScript, and Go SDKs, which emits an OpenTelemetry span for each tool it runs.

Two steps get those spans to you. First, set up SDK tracing inside the process that runs the worker: install the SDK, register a tracer provider, point an OTLP exporter at your backend, and configure the SDK options. Second, open the network path so traffic from the sandbox can reach your observability platform or OpenTelemetry Collector.